**My teammate's demo using `thread` ran fine in their organization, but mine returns `thread_unsupported_request`. What could explain the difference?**

Check whether your organization has a zero data retention arrangement. Under Legacy ZDR and under Enterprise Frontier Safeguards (EFS ZDR, in beta), the Claude API blocks some `/v1/messages` requests that include `thread` and answers with HTTP `400` and the error `thread_unsupported_request`. Message threads aren't ZDR eligible: they hold the conversation, system prompt and tools in memory for up to 1 hour after last use.

To get the call through, leave out `thread` and send the full conversation in the request. A standard Messages API call is ZDR eligible. The block covers some threaded requests rather than all of them, so one success doesn't guarantee the next.